A `claude.exe` value under the `ExcludedApplications` registry key excludes Claude Desktop on third-party (3P) from Windows Error Reporting. Set it from an elevated PowerShell window, or have a device management tool write it to the 64-bit registry view:

```powershell
reg add "HKLM\SOFTWARE\Microsoft\Windows\Windows Error Reporting\ExcludedApplications" /v claude.exe /t REG_DWORD /d 1 /f /reg:64
```

The command prints `The operation completed successfully.` Helper programs that have other file names aren't covered by the value. Where the `LocalDumps` registry key is set up, Windows still saves crash dumps to the folder that this key specifies.